How to structure a prompt, how to be clear and direct, and how to assign roles are the first three topics in Anthropic's course on prompting Claude with Amazon Bedrock. They appear as Basic Prompt Structure (Chapter 1), Being Clear and Direct (Chapter 2) and Assigning Roles (Chapter 3). Together they make up the Beginner level of the Bedrock Edition of the Prompt Engineering Interactive Tutorial, in the anthropics/courses GitHub repository.